`customer-bucket-setup.tf`, the Terraform file that creates an Amazon S3 bucket for Claude Platform's Enterprise Frontier Safeguards (EFS), needs Terraform 1.5 or later and AWS provider 5.x or 6.x, constrained as `>= 5.0, <= 6.75.0`. Apply it unchanged, with credentials for the AWS account that will own the bucket, from a directory containing nothing else. Each bucket gets its own directory.

```bash
terraform init
AWS_REGION=us-east-1 terraform apply -var "bucket_name=<bucket name>" \
  -var "organization_id=<organization id>" -var "region=us-east-1"
```

After the apply completes, press "Test setup" in the Claude Console.